Twice this quarter, Idris learned about a release the day before it shipped. Engineers had tracked both in Linear for weeks, but nobody thought to ask the legal team, and he has no time to read every ticket.

The Product Legal plugin in the Claude marketplace includes launch-watcher to catch these cases. It monitors the launch tracker, either Jira or Linear, for upcoming launches that likely need legal review, and it flags them before product counsel gets surprised. It runs daily.

Idris can also trigger it himself by asking "what launches are coming". What launch-watcher produces is a flag on launches that likely need review. The review itself belongs to another part of Product Legal, the launch-review skill, which checks a launch in full against the user's framework and risk calibration.